**Task guide: matching a need to a use of Claude at Canva**

Canva, the design and collaboration platform, gave its employees Claude for Work. Anthropic's customer story about the company records how its teams apply Claude, and this guide arranges those uses by need.

**If a template needs testing and revision:** Canva's designers have Claude populate the template with content from screenshots, and they use Claude to simulate user testing and iterate on it.

**If an idea has to be tried with real users and no developer resources are available:** Teams at Canva build interactive components with Claude, and those components can be tested with real users.

**If a new feature is hard to explain in words:** Canva's product managers develop a prototype with Claude and use it to explain the concept visually to engineers or designers. Samantha Garrett, head of Canva's internal AI Solutions team, passed along one product manager's comment that Claude made possible prototypes they wouldn't have attempted otherwise.

**If an employee lacks specialized design tools:** The story says Claude democratizes prototyping at Canva, which means that employees can create designs without such tools.

**If copy must match the brand:** Team members use Claude to write quickly in the correct tone and nuance, a use that the story describes as ideal for polishing content and for brand voice consistency.

**If the task is code:** The story credits Claude's code generation with boosting engineering productivity.

**If a business team needs something custom:** According to the story, business teams at Canva can create custom solutions independently with Claude.